**`name` in `except.tools` and `only.tools`**

`name` is the read-only string in each entry of two lists in the Anthropic Terraform provider's `anthropic_beta_agents` data source. Both lists are under `web_fetch.url_sources.client_tool_results`, which says which custom tools' results contribute URLs that may be fetched:

```
client_tool_results.except.tools.name
client_tool_results.only.tools.name
```

The value is the name of the tool. It is compared exactly, so upper and lower case letters are different.